**Testing whether an MCP SDK can be generated from the specification**

Deciding which layers of an SDK suit deterministic code generation and which suit model assistance is one outcome the Model Context Protocol (MCP) maintainers hope to get from a trial run. In it, the specification is the input, a candidate Tier 1 SDK plus matching quickstart examples are the output, and the conformance test suite checks both. Published findings and a recommendation for the following cycle would complete the work. The roadmap of 2026-11-16 tentatively assigns this to the SDK Working Group as the generated-artifacts experiment.